**Keeping detection logic out of a public plugin scanner**

Publishing detection logic and regression fixtures next to a deployed scanner is something the scan-plugins README (anthropics/claude-plugins-community) tells organizations to avoid. Its advice is to keep a detailed review prompt somewhere private and supply it via the `policy-prompt` input, taken from a trusted ref rather than from the change being reviewed.

```yaml
with:
  anthropic-api-key: ${{ secrets.ANTHROPIC_API_KEY }}
  policy-prompt: .github/policy/prompt.md   # repo-local, synced from private source
```

The default it replaces lists no heuristics: it points to the public Software Directory Policy and Acceptable Use Policy and requests a pass/fail verdict. That deliberately minimal file is `policy/prompt.md`.